**The Excel implementation workbook in Claude Academy's AI policy example**

The Excel workbook is the implementation and tracking tool that Claude creates alongside the Word policy in Claude Academy's "Generate an AI policy" example. Its tabs cover use case requests, risk assessment, training tracking, vendor evaluation, compliance monitoring and a policy exception log. The file includes data validation dropdowns, conditional formatting that highlights risks, working formulas for scoring, frozen headers for navigation and an executive dashboard summarizing governance status.